**Chain-of-thought (CoT) prompting for classification**

Chain-of-thought (CoT) prompting asks Claude to "think out loud" before it commits to a classification. The explicit reasoning helps catch subtle distinctions that direct classification can miss. In the Claude Cookbook guide "Classification with Claude", which uses Claude Haiku 5.5, the example pair is "I have a question about my bill" (Billing Inquiry) and "This charge seems wrong" (Billing Dispute), which differ in intent and tone. The guide adds CoT after retrieval-augmented generation (RAG), the step that supplies similar labeled tickets, because some edge cases were still ambiguous.